A front-end developer building a budgeting app wants the assistant's actions to show up as interactive elements inside the chat instead of plain text, and he wants replies to appear as they are written.

Claude Quickstarts (anthropics/claude-quickstarts) has an example named Managed Agents with CopilotKit and AG-UI. It is a personal finance assistant chat app built on a Claude Managed Agent and rendered with CopilotKit. The project demonstrates three techniques. It bridges a managed-agent session to the AG-UI protocol. It streams replies token by token using event deltas. It also renders the agent's tool calls as interactive generative UI components in the chat, which is the behavior he is after.